An Android developer at a fitness coaching company hears that clients can't tell whether Zoom's AI features are on during sessions held inside the app. She wants a small on-screen marker, plus a second one when automatic summaries are available.

The Zoom plugin's meeting-sdk reference (anthropics/knowledge-work-plugins) shows a Java pattern for displaying AI Companion status in an embedded meeting. It uses `InMeetingAICompanionController`, the Zoom Meeting SDK's Android controller for checking AI Companion status and features:

```java
public void updateAICompanionUI() {
    InMeetingAICompanionController aiController = getAIController();
    
    if (aiController.isAICompanionEnabled()) {
        aiIndicator.setVisibility(View.VISIBLE);
        
        if (aiController.isFeatureAvailable(AICompanionFeature.SMART_SUMMARY)) {
            summaryBadge.setVisibility(View.VISIBLE);
        }
    } else {
        aiIndicator.setVisibility(View.GONE);
    }
}
```

When `isAICompanionEnabled()` returns true, the indicator becomes `View.VISIBLE`. The summary badge appears only if Smart Summary, which auto-generates a meeting summary, is also available. When AI Companion is not enabled, the indicator is set to `View.GONE`.